**Per-wallet platform settings in TRES Finance**

Platform settings in TRES Finance apply to a blockchain or exchange and can optionally be narrowed to one wallet. The narrowing is done with `internalAccountId`, the `id` that the TRES MCP GraphQL API returns when a wallet address is looked up with `internalAccount(identifier: "0x...")`. The tres-settings-management skill in the TRES Finance plugin for Claude Code gives Claude two wallet-level workflows that share one pattern: resolve the address, read the present values, show the change, obtain approval and then execute.

One workflow sets a sync start date on Polygon. After resolving the wallet, Claude fetches `minLastSyncedAt` with `platformSettings(platform: POLYGON, internalAccountId: {id})` and shows the old and new values. With approval given, it executes the call below, whose date is only an example:

```graphql
setPlatformSettings(platform: POLYGON, internalAccountId: {id}, minLastSyncedAt: "2025-01-01T00:00:00+00:00")
```

The other workflow adds balance diff, a form of activity tracking configured as a balance rollup, for a chain's native asset. In the skill's Ethereum example, Claude reads `platformSettings(platform: ETHEREUM, internalAccountId: {id})`, announces "Adding balance rollup for native asset (DAILY interval) on wallet {name} / ETHEREUM", asks for approval and then runs:

```graphql
setPlatformSettings(platform: ETHEREUM, internalAccountId: {id}, balanceRollupSettings: {assetIdentifiers: ["native"], interval: DAILY})
```

Should the API report an invalid enum value, the skill reads this as a wrong value for a setting. Its fix is to run the MCP `introspect` tool on the enum type so that the valid options can be shown.